Marguerite manages identity for a university research office, where staff reach Claude through the institution's own sign-in page. When she learns that Anthropic is retiring Standard and Premium seats in Claude Enterprise, she pulls out her old setup notes, expecting to reconnect the login provider and prove ownership of the email domain all over again.

Neither job is needed. Single sign-on (SSO) configuration and domain verification are settings of the Claude Enterprise organization as a whole, and renaming the seats to Claude Enterprise leaves them completely untouched. SCIM provisioning, which syncs user accounts from the identity provider, is a separate matter. If her office uses it, she should confirm before the migration that all Claude Enterprise users are listed in the identity provider and that every group needing seats appears in the Enable group mapping table under Organization settings → Organization and access → User provisioning → SCIM directory sync.